**Q: An older example I found returns `resultType: "upload_required"` for MCP file uploads. I thought that was the only way. Will Claude reject one form or the other?**

Claude accepts both forms. Before the File Uploads and Downloads extension (`io.modelcontextprotocol/files`) adopted `input_required`, an upload request had the `resultType` `upload_required`, with `uploads` directly in the result. An upload request is the response in which your MCP server asks Claude to send a file.

In the current form, `resultType` is `input_required`, the result includes `requestState`, and `uploads` sits under `io.modelcontextprotocol/files` in the result's `_meta`. The extension is experimental, so expect further breaking changes.